Suppose the workload was not ready while the Claude Console was waiting for its first token exchange. The issuer, service account and federation rule are still there, and the test can be started again from the rule's detail page. That 15-minute listening period is the later of two checks in the Connect workload wizard for Workload Identity Federation. An earlier, optional one confirms before any resource exists that Anthropic can retrieve and parse the provider's public key set (JWKS) from the entered URLs. You run it by selecting **Verify issuer**.